"I asked for the login email and it didn't work," a new hire tells the help desk, and another says her phone code never got her in. The technician wants to see which step failed in each case. In a Claude Enterprise organization, audit logs record these steps as separate events.

For magic links, the links sent by email, `user_requested_magic_link` marks the request and `user_attempted_magic_link_verification` marks the attempt to verify. Both carry `email_address` and `is_successful` in their event info.

For phone codes, `user_sent_phone_code` marks the sending and `user_verified_phone_code` marks verification with the sent code. Both carry `phone_number` and `channel`, which is SMS or Call.

With an export from an Owner, the technician can filter by email address or phone number and read `is_successful` on the magic link rows.